EFS (Enterprise Frontier Safeguards), a beta on Amazon Bedrock, has an availability limit tied to one agreement. If a company has a Business Associate Agreement (BAA) with Anthropic, EFS is not currently available to that organization on the Bedrock platform. The agreement that triggers this limit is the one signed with Anthropic, and the limit covers the organization as a whole on this platform.